**Does a customer-managed key disable anything under EFS ZDR?**

*Before enabling a customer-managed key, I want to know: do schema-constrained responses keep working on every Claude model?*

Not on all of them. Under Enterprise Frontier Safeguards zero data retention (EFS ZDR, currently in beta), a customer-managed key turns off structured outputs with Claude Fable and Claude Mythos models. If your `/v1/messages` calls to those models depend on structured outputs, account for that before enabling the key.

Three conditions define the restriction: the EFS ZDR arrangement, a customer-managed key, and a Claude Fable or Claude Mythos model. Otherwise, structured outputs are rated "Yes (qualified)" for Legacy ZDR and EFS ZDR: prompts and outputs aren't stored, and only the JSON schema is cached, for up to 24 hours since last use.